Archiving a workspace on Claude Platform is permanent and stops all requests through that workspace. It's required before deleting a user profile attached to the workspace. Archiving leaves the workspace's files and message batch results undeleted, yet you can no longer download or delete them afterward. Before you archive, take out whatever you still need and delete anything that you have to erase.